**Briefing: Before Releasing a Zoom Meeting SDK Web Client View Update**

This briefing collects the release-related advice in the Web Client View preflight runbook of the Zoom plugin, found under `partner-built/zoom-plugin` in Anthropic's knowledge-work-plugins repository. The runbook calls itself a recommended operational convention. It is not a required skill file, and `SKILL.md` remains the skill's entrypoint.

**Versions.** Two checks are tied to release time. Because SDK and API names can drift by version, the current names should be validated against the docs/raw-docs before release. The quarterly version enforcement windows should also be re-checked before release updates.

**Platforms.** Web, React Native and Electron are wrapper platforms in the runbook's terms, and it says they need extra runtime and bridge checks.

**State handling.** The runbook sets three expectations for how the app tracks a meeting. Changes in meeting or session state should be correlated with participant identity and role. Reconnects and waiting-room transitions should have explicit handling. Callback, promise and event handlers should stay idempotent, which means that running one again does not duplicate its action.

**Teardown.** The app should leave the meeting cleanly and release its SDK resources cleanly as well. Listeners and subscriptions should be removed when the component or the app is torn down.

**Where to validate.** The official documentation listed in the runbook is at https://developers.zoom.us/docs/meeting-sdk/web/ and https://marketplacefront.zoom.us/sdk/meeting/web/index.html. It lists raw docs in the repo at `raw-docs/developers.zoom.us/docs/meeting-sdk/web/client-view/` and `raw-docs/marketplacefront.zoom.us/sdk/meeting-sdk/web/client-view/`.